Every quarter, a finance analyst at a logistics company reviews software spending, and this time he wants a day-by-day view of Zoom activity for one month. His first script named only the month and left out the year.

The Reports reference in the partner-built Zoom plugin for Claude, in the GitHub repository anthropics/knowledge-work-plugins, gives the endpoint he needs. The Zoom Daily Usage Report is retrieved through the Zoom REST API with:

```bash
GET /report/daily
```

According to that reference, the endpoint takes two query parameters, `year` and `month`, and both are required. His request has to carry the year as well as the month. To cover a whole quarter, he makes one request for each of its three months, supplying `year` and `month` each time.